"Claude Code for Healthcare: How Physicians Build with AI" is a webinar from Anthropic, available on demand. It shows tools that healthcare workers have built for patient care using Claude Code. The session also includes an open Q&A with Anthropic's Claude Code team, covering technical questions about applying Claude Code in healthcare environments. Daisy Hollman of the Claude Code team is one of the featured speakers.